**Prioritizing preserved-thinking fixes by reasoning lost**

On Claude models with preserved thinking, such as Claude Fable 5.1, Claude Mythos 5.1 and Claude Haiku 5.5, each `thinking` block has a signature that records the system prompt, tools and messages that came before it. If a harness edits any of that history between Claude API requests, later blocks no longer match. This is a prefix break.

A harness with several causes of prefix breaks needs an order of work, and the ordering metric is turns of reasoning lost. It is computed with a replay probe, a tool that resends test conversations and summarizes each one. The summary supplies two values per conversation: the pattern diagnosed at its first break, and `distinct_dropped_blocks`. To score a cause, take every conversation whose first-break diagnosis carried that pattern and add up their `distinct_dropped_blocks`.

The score rewards fixing early breaks. An edit invalidates every thinking block after it, so a conversation that breaks near its start loses more blocks than one that breaks near its end. A cause that breaks all conversations at turn 2 therefore ranks ahead of a cause that breaks one in ten at turn 30.

Once ranked, the causes are handled separately, with one cause per diff. Keeping them apart means that any measured change can be credited to a specific fix, and that a fix can be reverted without undoing the others.

The fix itself depends on intent. An accidental edit is deleted. A deliberate edit is rewritten in append-only form, so that new information arrives at the end of the transcript and nothing already sent changes.